**How to set `_meta.ui.domain` for an MCP App in Claude**

An MCP App is an interface that an MCP connector displays in a Claude conversation. Setting `_meta.ui.domain` on the app's resource lets conversations share one sandbox origin, and you need that shared origin if the app runs its own OAuth flow. These steps apply to remote connectors. A local stdio server has no URL, so the field isn't available for it.

**1. Copy the connector URL.** Take the exact string configured for the connector in Claude. The scheme, the path, and any trailing slash are all part of what gets hashed.

**2. Compute the value.** Replace the example URL with your own and run:

```shell
node -e 'const yourServerUrl = "https://example.com/mcp"; console.log(require("crypto").createHash("sha256").update(yourServerUrl).digest("hex").slice(0,32) + ".claudemcpcontent.com")'
```

The command takes the SHA-256 digest of the URL in hexadecimal, keeps the first 32 characters, and appends `.claudemcpcontent.com`.

**3. Set the field.** Put the printed string in `_meta.ui.domain`. Claude requires exactly the form `{hash}.claudemcpcontent.com`, with `{hash}` standing for those 32 hexadecimal characters.

**4. If Claude rejects the value, compare URLs character by character.** One of the usual causes is that the hashed URL isn't the URL Claude connects to. `https://example.com/mcp` and `https://example.com/mcp/` look nearly the same but yield different hashes. Run the command again with the configured URL and update the field with the new output.